A compliance analyst is writing an assessment and drafts the sentence "developers cannot bypass the restrictions on AI-run commands." A colleague then shows her that he made one build command run freely by editing a file in his own profile.

Her sentence needs correcting. The operating-system-level sandbox around shell commands in Code sessions of Claude Desktop on Claude for Government (macOS and Linux) restrains Claude, but it does not restrain a user who decides to relax it. Users have two ways to do so in their Claude Code settings. They can broaden the set of files that sandboxed commands may read or change, or they can exempt particular commands from the sandbox. An exempted command executes outside the sandbox, governed by whichever permission mode the user picked for that session. Her assessment should describe the sandbox as a limit on Claude's actions.